Error handling that waits for the SDK to raise an API error will miss one failure of Claude API structured outputs. When Claude Opus 5.6 or Claude Sonnet 5.6 produces output that never fits the schema, the call comes back as a billed 200 (Amazon Bedrock uses a 400 instead), no automatic retry happens, and a batch lists the item as `succeeded`. The sign of trouble sits in the response itself:

```json
"stop_reason": "schema_enforcement_failed"
```